**Q: Re-ran the failed job and it passed. OK to close?**

No. The `incident-investigate` checklist in Anthropic's claude-tag-oncall plugin puts it this way: "A retry that worked is evidence, not a fix." If re-running the failed thing made it pass and nothing else changed, then whatever caused the failure, such as a race or a dependency blip, is still there and will be back. Report the issue as unresolved, note that the retry succeeded, and never close it on the strength of that retry.